**My setup script calls `ant beta:sessions create` in a loop and sends messages later. Any risk on the self-hosted Claude Managed Agents Compose stack?**

There is one: the loop can occupy every worker before any conversation starts. A worker is the process that runs a session's sandbox container, the stack has 10 of them, and a session grabs a free one the moment it is created. The first message has nothing to do with it. A session that never receives a message can sit on its worker for as long as an hour, and while all 10 are held, the tool calls of any other session wait. Archive the sessions that you end up not using:

```bash
ant beta:sessions archive --session-id <session-id>
```